**Clangd LSP: C and C++ code intelligence in Claude Code**

Clangd LSP is a plugin in the Claude plugin marketplace, listed at claude.com/marketplace/plugins/clangd-lsp. It integrates clangd into Claude Code so that Claude Code can offer intelligent assistance with C and C++ code. Clangd is the official LLVM/Clang language server. A language server is a program that analyzes source code and supplies information about it to another tool, which in this case is Claude Code.

The marketplace listing summarizes the benefits for C/C++ projects in three items: real-time error detection, code completion and automatic formatting.

The listing also names four key features. The first is code intelligence, which comes with IntelliSense and symbol navigation. A symbol is a named element of a program, such as a function or a struct. The second is real-time diagnostics and linting, where diagnostics are reports of problems in code and linting is the automated checking of code for likely mistakes. Automatic code formatting is the third. The fourth is background indexing, which the listing describes as improving performance on large codebases.

File coverage spans both languages. The plugin supports all common C and C++ file extensions, and the listing gives seven of them by name: .c, .h, .cpp, .cc, .cxx, .hpp and .hxx. Because the list is introduced with the word "including," these seven are examples of the supported extensions.